**Q: Redraft's finished, so the gap gets marked closed in the tracker now, correct?**

Not yet. The policy-redraft skill in the regulatory-legal plugin of anthropics/claude-for-legal tells Claude never to close a gap in the gap tracker just because a redraft exists. A gap closes only when the redraft has been both applied and approved, and that is the policy owner's action. If you say "close the gap now that you've redrafted it," the skill has Claude decline with this reply: "I produce the proposal. The gap closes when you've reviewed, applied, and approved the change. When that's done, tell me and I'll update the tracker."